# Questions and answers: can my Claude Code cloud session reach this host?

These answers assume a Claude Code cloud environment with **Limited** network access and the **Allow package managers** checkbox checked, the settings a new environment starts with. If the unified HIPAA configuration is applied to your organization, its own network access rules apply.

**Can the session call Anthropic's API or open Claude's documentation?**
Yes. The default allowlist includes api.anthropic.com, docs.claude.com, platform.claude.com, code.claude.com and support.claude.com, along with claude.ai, claude.com, anthropic.com and www.anthropic.com.

**Which container registries are reachable?**
Docker's hosts (registry-1.docker.io, auth.docker.io, hub.docker.com, download.docker.com), plus gcr.io and `*.gcr.io`, ghcr.io, mcr.microsoft.com and public.ecr.aws.

**My app is Flutter with an iOS target. Are its registries covered?**
pub.dev serves Dart and Flutter, and cocoapods.org serves iOS and macOS; both are listed, as is swift.org.

**What about PHP, .NET, Elixir, Perl or Haskell?**
The matching hosts are packagist.org for Composer, nuget.org for NuGet, hex.pm for Elixir and Erlang, cpan.org and metacpan.org for Perl, and hackage.haskell.org.

**Are Linux distribution hosts included?**
`*.ubuntu.com`, launchpad.net and `*.nixos.org` are.

**Can I download Kubernetes or HashiCorp tools?**
dl.k8s.io and releases.hashicorp.com are allowed, together with repo.anaconda.com for Conda, nodejs.org, and the Apache and Eclipse hosts.

**Do monitoring services work?**
Datadog (`*.datadoghq.com`, `*.datadoghq.eu`) and Honeycomb (api.honeycomb.io) are on the list.

**Are mirrors and font hosts allowed?**
Content delivery entries include sourceforge.net, packagecloud.io and fonts.googleapis.com.